**Our attempt to get an MCP server's authorization server to trust our identity issuer was refused. Where do I find the reason?**

Read `result_code` on the `mcp_server_managed_auth_issuer_registered` activity from the Compliance API (`GET /v1/compliance/activities`). That activity covers issuer registration for enterprise managed authorization (auto-connect), and `result_code` refines its `outcome` field. When `outcome` is "refused", three codes are defined. "access_denied" means the authorization server refused the request as not permitted. "issuer_in_use" means it reported that the issuer is already registered. Both are error codes the authorization server itself returned. "authorization_server_rejected" covers any other refusal. When `outcome` is "success", `result_code` is also "success". Values may be added over time, so treat an unrecognized code according to `outcome`.